**Q: Example config for Claude apps gateway → my proxy → Google Cloud's Agent Platform, with identifying headers?**

Set `base_url` on the upstream to your proxy's address, and put the headers in a `headers:` map, which requires Claude Code v2.1.277 or later on every gateway replica. In `gateway.yaml`:

```yaml
upstreams:
  - provider: vertex
    region: us-east5
    project_id: example-prod
    base_url: https://upstream-proxy.internal.example.com/v1
    auth: {}
    headers:
      x-source: claude-apps-gateway
      x-proxy-token: ${PROXY_TOKEN}
```

The `vertex` provider is Google Cloud's Agent Platform, and `auth: {}` uses Application Default Credentials. Your proxy reads `x-source`, while `x-proxy-token` carries a token taken from the `PROXY_TOKEN` environment variable. Unless the proxy removes these two headers, the provider receives them as well.